**Q: I'm new to MCP. How do I declare that my tool returns a list of users?**

A: Set `"type": "array"` at the top of the tool's `outputSchema`, the JSON Schema for its output. Model Context Protocol (MCP) proposal SEP-2106 (created 2026-01-06, Final) shows this with a `list_users` tool. The `inputSchema` stays `"type": "object"`, because tool arguments are always objects:

```json
{
  "name": "list_users",
  "description": "List all users in the system",
  "inputSchema": {
    "type": "object",
    "properties": {
      "limit": { "type": "integer", "minimum": 1, "maximum": 100 }
    }
  },
  "outputSchema": {
    "type": "array",
    "items": {
      "type": "object",
      "properties": {
        "id": { "type": "string" },
        "name": { "type": "string" },
        "email": { "type": "string", "format": "email" }
      },
      "required": ["id", "name"]
    }
  }
}
```

When the tool returns that array in `structuredContent`, the server MUST also emit a `TextContent` block with the serialized JSON, since pre-SEP clients may reject non-object values.